**One opening message shapes the sample async loop**

Only a single user message, the opening task, ever enters the sample Python loop for async tools on the Claude Messages API. After that, the `user` messages that the program sends carry tool results. Adding user text to the last message by hand conflicts with this design, because that message gets rebuilt by code that expects only results in it. The code in question is the function `add_results`.